**The QuickDesign skill's hard rule on multiple photos**

The QuickDesign skill, part of the anthropics/claude-plugins-community repository, gives Claude a hard rule for nano-banana-2 image edits and Seedance 2.0 R2V (reference-to-video) generation. If the user has uploaded multiple photos of the same subject, every one of them is passed as a reference image. Its examples are a product shot from front, top and detail, an actor in two outfits, and a setting seen from two angles. The skill calls putting those details into prose instead "a regression", since the model must imagine what the words meant and almost always invents details that don't match.